**What query does tres-invoice-bill-matching run when I paste a tx hash?**

In Branch A of that skill (part of the TRES Finance plugin for Claude Code), the branch used when you start from a transaction hash, Claude is told to fetch the transaction from the TRES GraphQL API along with its `children`, the sub-transactions that make it up. Each child carries its amount, `balanceFactor`, internal-transfer flag, fiat value, sender, recipient and asset:

```graphql
query GetTx($hash: String!) {
  transaction(identifier: $hash, currency: "usd", limit: 1) {
    results {
      id identifier timestamp platform
      children {
        id amount balanceFactor isInternalTransfer
        fiatValue
        sender    { identifier displayName isInternal }
        recipient { identifier displayName isInternal }
        asset { symbol identifier }
      }
    }
  }
}
```

Those child fields are what the skill then uses to pick the sub-transaction to match against an invoice or bill.